After an overnight data-cleaning job paused on its spending limit unnoticed, an analytics team added `session.budget_reached` to the notifications it receives. They waited for last night's event to show up, and it never did.

In Claude Managed Agents (beta), a webhook event goes only to endpoints that are subscribed to its `data.type` at the moment of emission. When no endpoint is subscribed to that type, the event is never delivered, and adding the subscription afterward does not backfill it.

The team can learn last night's session state by fetching the session through the API. For the future, it should list the event types it will depend on and subscribe to them on the Webhooks page of the Claude Console before launching the work that produces them.